**Reference card: from a user profile event to the profile, in each SDK**

A user profile event in organization webhooks (beta on the Claude API) is a pointer. Its envelope has `"type": "event"`, an event `id` such as `whe_4f2a9c1e7b3d5a8f0e6c2b9d1a7f3e5c`, a `created_at` time, and a `data` object. Delivery isn't live, so Anthropic doesn't send these events, but the format is fixed enough to code against.

| Field in `data` | Meaning |
| --- | --- |
| `type` | The event type |
| `id` | The user profile's ID, such as `uprof_011CZkZCu8hGbp5mYRQgUmz9` |
| `enforcement_action_id` | The restriction or ban concerned, starting with `enac_` |
| `organization_id` | The organization's ID |

Neither the action nor the profile travels with the event. Learning what changed takes one more request, `GET /v1/user_profiles/{id}`, with `data.id` as the ID.

| Language or tool | Call |
| --- | --- |
| Python, Ruby | `client.user_profiles.retrieve()` |
| TypeScript | `client.userProfiles.retrieve()` |
| Go | `client.UserProfiles.Get()` |
| Java | `client.userProfiles().retrieve()` |
| C# | `client.UserProfiles.Retrieve()` |
| PHP | `$client->userProfiles->retrieve()` |
| Rust | `client.user_profiles().retrieve()` |
| CLI | `ant user-profiles retrieve` |

When porting between languages, note that Go names the method `Get`, while the others use a form of "retrieve". Java and Rust reach the resource through a method call with parentheses, unlike TypeScript and Python.

Whichever client you use, check the betas that it sends. A request whose `anthropic-beta` header includes `user-profiles-2026-09-04`, or any earlier user profiles beta, returns a profile without `enforcement_status` and `enforcement_actions`, the two fields that describe enforcement. The same header makes the `enforcement_status[]` list filter answer `400`. Dropping that beta from the request restores the fields.